Two vendors may both turn text into vectors for your Claude application, so what separates them? Ask how much data trained each model and how well that data matches your field. Ask how quickly an embedding lookup completes and what the end-to-end latency is, giving this extra weight if you plan a large-scale production deployment. Ask whether the model can be trained further or specialized. Anthropic names these considerations dataset size and domain specificity, inference performance, and customization.